**I cancelled the automatic continue in Claude Code. Will it come back on its own?**

*I assumed that cancelling turns the feature off for good. Is that right?*

Not quite. Cancelling the wait for a claude.ai usage limit reset affects only the current reset window. During that window, Claude Code won't start another wait by itself, and the task stays put until you do one of two things: send a prompt, or run `/rate-limit-options` and pick the row beginning **Wait here, then continue automatically**, which starts the wait again. Once the next reset window begins, Claude Code starts fresh, so hitting the limit then can trigger a new automatic wait.